**Q: I'm writing my first skill, and the job has a lot of moving parts. I was planning to put a summary of the whole process at the very end of SKILL.md as a recap. Is that where Anthropic's skill-creator guidance would put it?**

No, the guidance points to the other end of the file. The workflow patterns reference (`workflows.md`) of the skill-creator skill in Anthropic's anthropics/financial-services repository says: "It is often helpful to give Claude an overview of the process towards the beginning of SKILL.md." The words "often helpful" make this a recommendation rather than a requirement.

That advice belongs to the sequential workflow pattern, which the reference recommends for complex tasks like yours. Under that pattern you break the operations into clear, sequential steps, and the overview near the top lists those steps in order.